**Q: I'm building a dashboard for outcome grading and want to show why a round was rejected, which round it was, and how many tokens the grader used. Where does that data live?**

All of it is on the `span.outcome_evaluation_end` event in Claude Managed Agents on Amazon Bedrock (beta), emitted when an evaluation cycle completes. Besides the `result` verdict, it carries:

- `explanation`: a human-readable reason for the verdict. For `needs_revision`, it describes which criteria failed and why.
- `iteration`: the revision cycle, 0-indexed, so the first round is 0.
- `outcome_id`: the `outc_` ID of the outcome being evaluated.
- `outcome_evaluation_start_id`: the id of the matching `span.outcome_evaluation_start` event.
- `usage`: token usage summed across all grader model requests within that cycle.